**Admin API and admin removal, by organization type**

The Admin API handles the removal of an organization admin differently in the two organization types it serves:

| Organization type | Can the Admin API remove an admin? |
| --- | --- |
| Claude Console | Yes, with the right credential. In a few organizations the request returns a 400 error with any credential. |
| Claude Enterprise (claude.ai) | No. Admins are removed in claude.ai organization settings. |

Check the organization type before building admin removal into an automated workflow.